**`BLOCKING` versus `FLAGS` in a portfolio review**

Some data problems would corrupt a drift table outright, while others only need a caveat. The first kind produces a `BLOCKING` verdict and has to be settled with the advisor before the review moves on; the second produces `FLAGS`, and the review continues with its caveats shown in the output. To trace the damage, a `Contaminates` column in the flag table identifies which later figure each problem feeds, and passed checks are listed too. No data gets fixed, no position removed and no missing field estimated along the way. All of this describes the `holdings-sanity` subagent in Anthropic's Claude for Financial Advisors plugin.